# Architecture review: can this deployment adopt Resumable Messages?

A review board can settle eligibility for Resumable Messages, the Claude Platform feature that continues a stopped turn with a resumption token, by checking the release status, the platform and the model.

## Release status

The feature is in beta and uses the header `resumption-2026-10-08`. It is provided under your agreement with Anthropic, for example the Commercial Terms of Service, and under the Beta Services section of the Service Specific Terms.

## Platform

Every supported platform offers it as a beta, and cloud requests need the beta header just as Claude API requests do.

| Platform | Restriction |
|---|---|
| Claude API | None listed |
| Amazon Bedrock | Unavailable in AWS GovCloud |
| Amazon Bedrock (`bedrock-runtime`) | InvokeModel only, streaming or not; no Converse; unavailable in AWS GovCloud |
| Claude Platform on AWS | None listed |
| Claude Models on Google Cloud (Anthropic managed) | None listed |
| Claude Models on Google Cloud (Google managed) | None listed |
| Microsoft Foundry | None listed |

The table covers availability only, and some platforms add their own request rules. A `bedrock-runtime` service built on the Converse API has to move these calls to InvokeModel first.

## Model

Fourteen models support the feature:

- **Fable:** `claude-fable-5-2`, `claude-fable-5-1`, `claude-fable-5`
- **Mythos:** `claude-mythos-5-2`, `claude-mythos-5-1`, `claude-mythos-5`
- **Opus:** `claude-opus-5-6`, `claude-opus-5-5`, `claude-opus-5`, `claude-opus-4-8`
- **Sonnet:** `claude-sonnet-5-6`, `claude-sonnet-5-5`, `claude-sonnet-5`
- **Haiku:** `claude-haiku-5-5`

## Two sample rulings

A proposal to run `claude-sonnet-5-6` on Microsoft Foundry passes, provided that the team accepts beta terms and sends the header. A proposal to run `claude-haiku-5-5` on Amazon Bedrock in AWS GovCloud fails on platform, even though the model is supported.